**Q: Which parts of the EFS application's benefits sit behind the terms on Claude Platform, and which don't?**

Two of the three need the terms. On Claude Platform, Enterprise Frontier Safeguards (EFS, in beta) and Enterprise Data Controls are usable only after your company accepts the EFS terms.

The data retention exemption is the exception. It lets an organization that already has Legacy zero data retention (Legacy ZDR) use supported Covered Models, the models that require data retention, under Legacy ZDR. Eligible organizations marked **Internal use** receive it whether you accept the terms or not.

The exemption has limits: it doesn't turn Legacy ZDR on, it excludes organizations with HIPAA readiness turned on, and when it comes from this application it doesn't cover Cyber Verification Program requests.